**Q: I was about to write a class that stitches Claude's streamed events back into one response object. Does the Java SDK already ship something for that?**

It does: `MessageAccumulator`, in `com.anthropic.helpers.MessageAccumulator`. This Anthropic Java SDK helper records streamed events as you process them and builds up a `Message` similar to what the non-streaming API would have returned. Three calls are involved. `MessageAccumulator.create()` makes one, `accumulate(event)` feeds it each event, and `message()` gives you the result once the stream has ended.

```java
MessageAccumulator messageAccumulator = MessageAccumulator.create();

try (StreamResponse<RawMessageStreamEvent> streamResponse =
         client.messages().createStreaming(params)) {
    streamResponse.stream().forEach(event -> messageAccumulator.accumulate(event));
}

Message message = messageAccumulator.message();
```

Here `client` is a synchronous client and `params` is a `MessageCreateParams`. The accumulator works with asynchronous streams as well.